The operations director of a food bank wants Claude for eight staff members. Her first idea is to have each person buy an individual Pro subscription and then ask Anthropic for a charity rate on them.

That route has no discount attached. Anthropic doesn't offer standard discounted pricing on the individual plans (Pro, Max, and Ultra), and its Support team cannot issue one-off discounts or coupons. The better fit is Claude for Nonprofits, through which eligible nonprofit organizations can get discounted pricing on Team and Enterprise plans. Those are also the plans intended for organizations that want to use Claude with a team, whereas Pro is for individual consumers. Her next step is to check whether the food bank is eligible, because the discount applies only to nonprofits that qualify.